"Always on" describes how tool-call permissions work in the Claude Managed Agents API. What a developer does need is the beta header `managed-agents-2026-04-01`, because the capability is in beta regardless of the model, from `claude-sonnet-5-6` to `claude-opus-4-5-20251101`. The feature with these terms is called permission policies, and it controls which agent, MCP and custom tool calls can run.